**New to this. What does the JSON from the Compliance API Activity Feed look like? I want to sketch a parser.**

The top level has a `data` array of activities plus three paging fields: `has_more`, `first_id`, and `last_id`. Here is one entry from `data`:

```json
{
  "id": "activity_01DeFgHjKmNpQrStUvWxYzAb",
  "created_at": "2026-04-10T08:09:10Z",
  "organization_id": "org_01Wv6QeBcDfGhJkLmNpQrSt8",
  "organization_uuid": "abcdef01-2345-6789-abcd-ef0123456789",
  "actor": {
    "type": "user_actor",
    "email_address": "user@example.com",
    "user_id": "user_01TuVwXyZaBcDeFgH2JkLmN4",
    "ip_address": "192.0.2.34",
    "user_agent": "Mozilla/5.0..."
  },
  "type": "claude_chat_created",
  "claude_chat_id": "claude_chat_01CdEfGhJkMnPqRsTuVwXyZa",
  "claude_project_id": "claude_proj_01KGp4eZNug9ri4kE35RSppq"
}
```

Watch for the two `type` fields. The outer one names what happened, while `actor.type` describes who or what did it. Fields such as `claude_chat_id` are specific to the activity type, so other kinds of activity carry different extras.